Sending client tool results back to Claude does not reset its web search allowance. In the Messages API, a request whose final message is made up solely of `tool_result` blocks belongs to the same turn as the request before it, and so does a request that picks up after `pause_turn`. Searches from those earlier requests still count, unless Claude ran them from code execution as part of dynamic filtering, where code filters the results first. The limit being carried across requests is `max_uses` on the `web_search` tool.